**Q: When I follow a Claude Code session from another device, does a whole copy of each edited file get uploaded along with the edit?**

That stopped with Claude Code 2.1.359 (January 5, 2027). The feature you are describing is Remote Control, which shows your session on your other devices. In that release it was changed to upload an edit's diff without a whole copy of the file.

The same release made a related change to the `claude remote-control` command. It began attaching no whole-file git diff for git-ignored files, meaning files that git is told to ignore. The diff of an edit is still uploaded; what 2.1.359 dropped was the whole copy of the file and the whole-file git diff for git-ignored files.